**The `bin/` directory in a Claude Code plugin**

`bin/`, at the root of a Claude Code plugin, holds executables. While the plugin is enabled, its files are on the `PATH` of the Bash tool's shell, so Claude can call them as bare commands with no directory prefix. The PowerShell tool depends on sandboxing: a command that Claude runs with it outside the sandbox also finds the `bin/` files on its `PATH`, but a sandboxed PowerShell command doesn't find them.